**API key environment variables in Claude Code**

API key environment variables are a way to manage API keys in Claude Code, Anthropic's product for using Claude in the terminal to write, review, and ship code. An API key is a credential for accessing an API, and an environment variable is a named value that a program reads from the environment it runs in. The Claude Help Center article on this is "Manage API key environment variables in Claude Code."